A newly hired legal operations lead at a consumer goods company has been asked to list everything the team's intellectual property assistant can do before a planning meeting. The team uses the IP Counsel Plugin, `ip-legal`, from Anthropic's claude-for-legal GitHub repository, and the list she needs has eleven skills.

One, cold-start-interview, handles first-run setup. Three concern enforcement: cease-desist, takedown and infringement-triage. Three are first-pass screens: clearance for proposed marks, fto-triage for freedom to operate, and invention-intake for invention disclosures. Two review material: ip-clause-review for agreements and oss-review for open source licenses. The last two keep things organized: portfolio tracks registrations and renewal deadlines, and matter-workspace separates clients in multi-client practices. Each skill has its own folder under `skills/` in the plugin and a matching command, such as `/ip-legal:portfolio`.